Architects using Jonas's drawing-review service want to hand Claude a floor plan and get a marked-up copy back. His workaround so far has been to stuff the file's contents into the tool's arguments and its reply.

File transfers are the feature for this. His service reaches Claude through an MCP server, which users see as a connector. With file transfers, a tool on that server can receive a user's file from Claude or return a file to Claude, and the bytes stay outside the tool call and its result. That covers both directions Jonas needs: the floor plan going in and the marked-up copy coming out. One obligation comes with the feature. Once his server advertises file transfers, it must also follow Claude's limits on file transfers, in addition to the size and timeout limits for tool calls.